`sandbox.credentials.awsPairs` is unset by default in Claude Code, and it is needed only when AWS credentials use unconventional variable names. Claude Code automatically links `AWS_ACCESS_KEY_ID`, `AWS_SECRET_ACCESS_KEY` and `AWS_SESSION_TOKEN` into one credential when their whole values are masked in `sandbox.credentials.envVars`, which lets the sandbox proxy re-sign SigV4 requests. Naming any of those three conventional variables in a pair replaces the automatic pairing.